**Sent the wrong screenshot to Claude**

After submitting the wrong screenshot as base64 data in a Claude API request, a developer looks for a way to delete it and finds none, because users cannot delete images they have uploaded. The screenshot will not be used by Anthropic for model training. Had it been uploaded first and referenced by `file_id`, deletion would be possible in the place it was stored, the Files API.